**Q: I moved from a company on Claude Team to one on Claude Enterprise, and now I can't invite an outside contractor to an artifact by email. What changed?**

Probably the default. On both plans, inviting outsiders (in beta) depends on the setting **Email invitations outside your organization**, found in Organization settings > Artifacts. Team plans have it on by default, while Enterprise plans have it off. When the option doesn't appear for you, ask an Owner or Primary Owner.

Enterprise Owners have a narrower alternative called **Email invitations within your parent organization**. It permits invitations only to colleagues in your company's other organizations, so on its own it won't let you invite a contractor at an outside address.